Does extending the life of a cached prefix on the Claude API carry a separate fee? It does not. When a later request matches the stored prefix and is served from it, the countdown to expiry begins again, with no extra charge for the renewal. That event is a cache read, and it refreshes the entry's TTL (time-to-live) whether the entry was written with the default 5-minute lifetime or the 1-hour one.